A solar installer's quoting tool, built on `claude-opus-5-6`, runs a roof-shading calculation that takes minutes. On some runs the customer gets a full quote. On others, Claude says the calculation is underway and the program exits without ever reporting the numbers.

The calculation uses async tools on the Claude Messages API, where the app answers a slow call with `status: "running"` and sends the outcome later. Claude can wait for that outcome in two ways. It can call the `wait` tool, which the app declares in `tools`, or it can end its turn, giving a `stop_reason` of `end_turn` with no tool call. This program handled only the first.

A correct loop handles both. If Claude ends its turn while a call is running, the loop keeps going: it waits until a result is ready and sends it in a new `user` message.